Quotes for a solar panel installer are assembled by Claude in Microsoft Foundry, and Anthropic has enabled legacy zero data retention (Legacy ZDR) for the company's Azure subscription. The developer keeps a spreadsheet that marks every Claude feature "covered" on the strength of that approval.

Legacy ZDR covers particular features, so each row needs three lookups in Anthropic's documentation:

1. The feature eligibility table must mark the feature as eligible for Legacy ZDR.
2. "Feature support on Claude in Microsoft Foundry" shows whether Foundry offers that feature.
3. "What Legacy ZDR does not cover" lists the exclusions, and the planned use shouldn't be among them.

A row earns "covered" only after passing all three. Models are a separate matter: Covered Models require 30-day data retention unless the Anthropic account team confirms that the installer qualifies for zero data retention with them.